**Error codes of Delete Plugin**

Delete Plugin (`DELETE /v1/organizations/plugins/{plugin_id}`), in the Plugins API for Claude Enterprise organizations, can return two error codes in addition to the general HTTP errors that any method can return. `cmek_key_disabled` comes with HTTP status 400, and `sandbox_egress_restricted` comes with HTTP status 403. Each code appears in the response body as the value of `error.details.error_code`.